Coverage of 20,000+ coins is the number claimed in one Claude marketplace listing for crypto data. For those coins, the listing says, a Claude user can get real-time prices along with market cap, trading volume and rank. The product making this claim is the CoinGecko connector, which feeds live crypto market data powered by CoinGecko into Claude.